**Reviewing a session in Claude's example debate simulator**

Looking back on debate practice means seeing what was asked in each round, what the person answered and how the answer was judged. Claude Academy's example tool keeps that history, adds statistics covering all three rounds, and presents the research brief on the opposition's strongest counterarguments. This review is the Analysis Phase of the Debate Practice Simulator, an artifact built by Claude.